**Texas teachers and state science standards**

Texas uses TEKS Science, so a science standard lookup for a teacher in that state carries these parameters:

```
academicSubject="Science"
jurisdiction="Texas"
```

Other known states are passed the same way, as `jurisdiction="<state>"`. The lookup yields a Performance Expectation's exact wording along with its `caseIdentifierUUID`, and a state-specific standard, if one is returned, keeps its own code and text word for word. Claude follows this procedure with `find_standard_statement`, a Learning Commons Knowledge Graph tool, under the `k12-lesson-differentiation` skill in anthropics/k12-teacher-skills.